**Our code lives on a GitHub Enterprise host. How do I reference those repos in a Claude Tag Bundle, ideally as read-only?**

Put the host in front: `host/owner/repo` names one repository, and `host/owner/*` names every repository that the GitHub App reaches in the GitHub organization `owner`. They mirror `owner/repo` and `owner/*`, the forms without a host.

Read-only isn't possible with them, however. A Bundle's write access list (`repositories`) is the only list that takes the two host forms, and the read-only list (`read_only_repositories`) accepts just `owner/repo` on github.com. Also, `host` is never `github.com`, so entries for github.com carry no host prefix. The Claude Tag API is in beta and is available to Claude Enterprise organizations only.